The night before a hands-on session, a data analyst opens her laptop to see whether it is ready to install the practice benchmark. She would rather find a missing piece now than in the room.

For tau2-bench, Sierra's benchmark for agentic tool use, the setup guide of Anthropic's Picking the Right Model workshop lists three prerequisites:

- Python 3.12 or 3.13
- an `ANTHROPIC_API_KEY`
- `git`

The Python range is a hard requirement that comes from tau2-bench's `pyproject.toml`, so an interpreter outside those two versions does not qualify. She checks hers with one command:

```bash
python3 --version
```

Both versions are permitted, but the guide prefers 3.12 when it is available, because 3.13 needs the extra package `audioop-lts`. She uses `git` in the first install step, to clone the `sierra-research/tau2-bench` repository.